Live translation, Claude's feature for in-person conversations between speakers of two languages on one phone, is finished by tapping the close button. Two other actions also end the conversation: leaving the Claude app and locking the phone. Afterward the conversation appears in the user's chats, where no new messages can be sent in it. The feature is in beta on Pro, Max, and Ultra plans, in Claude for iOS (iPhone only) and Claude for Android.